**The `page` parameter of Claude Tag List Bundles**

`page` is an optional string query parameter of List Bundles, the beta Claude API method at `GET /v1/organizations/claude_tag/bundles` that lists an organization's Claude Tag Bundles. It carries a cursor, a token that marks which page of results to fetch next. The cursor is opaque, so it is not a page number to calculate: its value comes from the `next_page` field of a previous response.

```
GET /v1/organizations/claude_tag/bundles?page=<next_page value>
```